A campaign showing 0 impressions, a campaign that is not spending, a disapproved ad, a suspended account and a failed payment all lead to the same skill in PaidSync, the plugin that connects Claude to a user's own ad accounts. So does a request to look over a campaign before it launches. Whatever the ad platform, the skill for these cases is `campaign-check`.